**The three-part check before an Agent Skill is shared**

Anthropic's checklist for effective Agent Skills is meant to be run before a Skill goes to other people. An Agent Skill consists of a `SKILL.md` file and, optionally, reference files and scripts. The checklist is divided into core quality, code and scripts, and testing.

Core quality concerns what Claude reads: the description, the length of `SKILL.md`, the file structure and the wording. The `description` field in the YAML frontmatter gets two separate items. It must be specific and carry key terms, and it must say both what the Skill does and when to use it. At startup only the name and description of each Skill are pre-loaded, and `SKILL.md` is read once the Skill becomes relevant. "Helps with forms" fails both items. "Fills PDF form fields from spreadsheet data. Use when the user needs a PDF form completed" names the action, the file types and the occasion.

The code and scripts part covers error handling, dependencies, paths and validation. A bundled script should solve its problem itself and not defer the work to Claude. Its error handling should be explicit and helpful, and the script should be clearly documented. A validation script that reports which field is missing and lists the fields that do exist is an example of helpful error handling.

Testing is the last part, and it covers evaluations, models, real usage and team feedback. It has a numeric floor: no fewer than three evaluations should be created. The Skill should also be tested with Haiku, Sonnet and Opus, so a run on only one or two of those models leaves that item unchecked.